New sessions keep arriving on a self-hosted Claude Managed Agents server, and existing ones keep changing, long after risk detection has gone through its initial 28 days of history. To cover that activity, risk detection runs once a day and reviews whatever is new or modified since its previous run. That recurring run is called the daily check.